**What the report-builder gotchas file covers**

The gotchas file of the report-builder skill, part of Anthropic's Small Business plugin, describes seven failure modes in business reports:

1. Comparing a partial period against a full one.
2. Counting the same sale twice.
3. Dropping a group instead of showing zero.
4. Grouped rows that don't tie to the total.
5. Re-interviewing the owner about a saved report.
6. Filling in a plausible number for a missing one.
7. Leading with the table.

Every item comes with a short account of why it matters and a bad and good way to handle it.